**Glossary: five terms behind Claude on Apple platforms**

**Claude for Foundation Models.** A Swift package, named `ClaudeForFoundationModels` on GitHub, that makes Claude available as a server-side language model inside Apple's Foundation Models framework. It requires iOS 27, macOS 27, visionOS 27 or watchOS 27 and Xcode 27, all in beta. Its license is Apache 2.0. The source code and an example that you can run are at https://github.com/anthropics/ClaudeForFoundationModels.

**Messages API.** The part of the Claude API on which the integration runs. Requests travel from the app to the Claude API without Apple in the path. To learn how this underlying API works, read the Claude API reference.

**Provider protocol.** The interface that Apple defines for a model that plugs into Foundation Models; the package conforms Claude to the framework's `LanguageModel` protocol. The provider protocol fixes the package's reach. When it can express a Messages API capability, the package surfaces that capability, and when it has no representation for one, the package leaves it out.

**Framework surface.** The names that a Swift developer uses with any model in the framework, among them `LanguageModelSession`, `@Generable`, `Transcript` and `Tool`. These belong to Apple, and Apple describes them at https://developer.apple.com/documentation/foundationmodels. Types such as `ClaudeLanguageModel`, `ClaudeModel` and `AuthMode` come from the package instead.

**Beta.** The status of the integration on the Claude API. It applies to every model, so picking a different Claude model does not move an app off the beta. The package targets the server-side language model API that the OS 27 betas introduced, and APIs might change while the beta lasts.